**Claude Fable 5.2 (`claude-fable-5-2`) in Claude Code**

Claude Fable 5.2 arrived in Claude Code with version 2.1.321, released November 9, 2026, and became the default Fable model in that release. Its model ID is `claude-fable-5-2`. The model came with a 1M context window and a price of $8/$40 per Mtok (million tokens), with cache reads at $0.20/Mtok. That cache-read rate belongs to Claude Fable 5.2 specifically, because the price of a cache read differs from model to model.